Where should the cut fall? The developer of a music-theory tutor on `claude-haiku-5-5` currently summarizes everything up to a student's message, and the next stored entry is sometimes a second student message or an app-inserted instruction.

With compaction on the Claude API (beta, header `compact-2026-09-04`), the boundary affects whether thinking in the kept turns, those after the summary block, stays valid on a model with preserved thinking. The first kept message must have a different role from the last summarized message, and it can't be a mid-conversation `role: "system"` message. Otherwise the API merges it into the last summarized message.

One way to get the boundary right is to compact exactly the `messages` of a request the app already sent. The kept turns then open with Claude's reply to that request:

```text
summarized: the messages of an earlier request
first kept: Claude's reply to it
```